A recruiter named Tomás has an internal spec for a data analyst position that the hiring manager has signed off. His next job is the public posting, and he usually builds it by copying paragraphs from the spec and rewording them by hand for candidates.

In Claude Cowork, the Human Resources plugin has a skill listed for this step: `/interview-prep`. Its listed purpose is to draft the external job description from an approved role spec. The input is therefore a spec that has already been approved, and the output is the outward-facing description. It is a different skill from `/recruiting-pipeline` in the same plugin, which runs the hiring-manager intake and produces the role specification. With the plugin added, Tomás opens `/interview-prep` in Cowork. The plugin may not be available yet at companies where an admin manages plugins.